**Attaching a resource to a specific session**

To give a Managed Agents session a resource such as an uploaded file, a developer sends a `POST` request to that session's `resources` collection on the Claude API. The target session is named in the URL rather than in the JSON body: its ID goes into the string path parameter `session_id`. The full route is `/v1/sessions/{session_id}/resources`, and the operation, which is in beta, is called Add Session Resource.